**Comparison: the Customer Support plugin with and without connected data**

Anthropic's Customer Support plugin, part of the knowledge-work-plugins repository on GitHub, gets its information either from systems that the user has connected through Claude settings or from the user directly. The table shows what each connection contributes.

| Connection | What the team adds | What the plugin gains |
|---|---|---|
| Support platform | Its ticketing system | Ticket history and customer context |
| CRM | Its CRM | Account details and contact information |
| Knowledge base | Its wiki | Internal documentation and existing KB (knowledge base) articles |
| Project tracker | Its issue tracker | Bug reports and feature requests |

Consider a support agent who runs the plugin's `/escalate` command, which packages an escalation for engineering, product or leadership:

```
/escalate API returning 500 errors intermittently — 3
     Enterprise customers reported this week
```

With the connections in place, the ticketing system holds the history of these reports, the CRM holds details and contacts for the accounts, the issue tracker holds bug reports and feature requests, and the wiki holds internal documentation and earlier KB articles.

When these connections are missing, the plugin takes a different route. It asks the agent to supply the context manually, so the information about the reports and the customers comes from the agent. The plugin also offers frameworks and templates, and the agent fills them in with the team's own data.